**Will `/v1/messages` work for a Vertex-format gateway serving Claude for Excel?**

*Our gateway passes traffic through to Google Cloud Vertex AI. I figured the add-in hits `/v1/messages` whatever is behind it.*

That endpoint belongs to the `anthropic` format. With `gateway_api_format: vertex` in the manifest, the Claude Office add-ins (Claude for M365) treat your LLM gateway as a native Vertex pass-through and call these two endpoints, both of which it must expose:

```
POST /projects/{project}/locations/{region}/publishers/anthropic/models/{model-id}:rawPredict
POST /projects/{project}/locations/{region}/publishers/anthropic/models/{model-id}:streamRawPredict
```

The paths differ only in their ending. A request to `:rawPredict` sends a message and receives the complete response, while `:streamRawPredict` sends a message and receives a streaming response.